**Q: Does the first-party Claude API get better support for dynamic workflows than the cloud offerings do? I'd expect it to be ahead.**

All three platforms are at the same level. Dynamic workflows, the Claude Managed Agents feature that lets an agent write programs that run many agents and start runs of them, are offered on the Claude API, Claude Platform on AWS, and Claude Models on Google Cloud (Anthropic managed). On each one, you reach the feature through the Managed Agents API, its status is beta, and it covers all models. The Claude API has no wider model coverage and no more mature status than the other two. The required beta header is `managed-agents-2026-04-01`.